Build an evaluation of latency for a sample agent, apply just one technique at a time, and verify that output quality has not fallen to or below a threshold: this sequence is a full workflow for speeding up work on the Claude API. It exists in runnable form in the Claude Cookbook, as the notebook called "latency optimization on the Claude API".